A choir director named Ingrid wants to list the sheet music inside one Google Drive folder, skipping trashed items, and check which files open for anyone holding the link. Her attempt to write the folder condition with an equals sign goes nowhere.

In Google Drive API v3 `q` searches, the operator depends on the field. The google-drive-api skill's reference in anthropics/claude-tag-plugins shows that `parents`, `owners`, `writers` and `readers` use `in`, with the value written first. `properties` and `appProperties` use `has`. The fields `trashed`, `starred`, `sharedWithMe`, `visibility` and `shortcutDetails.targetId` use `=` or `!=`.

```
'FOLDER_ID' in parents and trashed = false
visibility = 'anyoneWithLink'
properties has { key='x' and value='y' }
```

The first line lists Ingrid's folder and the second finds link-visible files. The third shows the form for matching a property's key and value.